A travel-booking assistant built on Claude Managed Agents sometimes stops mid-task, and the traveler should get a phone notification when that happens. The developer has been holding an SSE stream open per trip just to spot those stops.

The webhook event `session.status_idled` fits. Anthropic POSTs it to a subscribed HTTPS endpoint when the agent awaits input (a tool approval, a custom tool result, or the next message), and also when the session pauses at its session budget. In a Python handler, where `event` is the result of `client.beta.webhooks.unwrap()` and `notify_user` is your own function:

```python
data = event.data
match data.type:
    case "session.status_idled":
        session = client.beta.sessions.retrieve(data.session_id)
        notify_user(session)
```

One limit applies: with async tools, `session.status_idled` might not fire for a call that waits on you. The budget case also means that not every delivery is a request for the traveler's input.